# Questions about plugin subagents in Claude Code

A plugin subagent comes from an installed plugin, whereas project and user subagents are files in `.claude/agents/` or `~/.claude/agents/`. Some frontmatter fields behave differently for it.

**Which fields does a plugin subagent ignore?**
Four: `permissionMode`, `mcpServers`, `hooks` and `initialPrompt`.

**What do they do elsewhere?**
`permissionMode` takes `default`, `acceptEdits`, `auto`, `dontAsk`, `bypassPermissions`, `plan`, or `manual`, which is another name for `default`. `mcpServers` adds MCP servers on top of inherited ones, each given as the name of a configured server like `"slack"` or defined inline with the server name as key and a full MCP server config as value. `hooks` sets lifecycle hooks for that subagent only. `initialPrompt` is submitted automatically as the first user turn when the agent is the main session agent (`--agent` or the `agent` setting), ahead of any prompt the user gives, with commands and skills processed.

**Why can't my own subagent be named `team:reviewer`?**
The colon is reserved for plugin-scoped identifiers such as `my-plugin:reviewer`. A `name` is a unique identifier of at most 256 characters that hooks receive as `agent_type`, and the filename may differ from it. It and `description`, which says when Claude should delegate, are the only required fields.

**Are broken files handled alike?**
No. In project, user, managed and `--add-dir` `agents` directories, a file is skipped and the cause goes to the debug log (run with `--debug`) if its `name` has a colon, a leading `-` or over 256 characters, if it has a `name` without a `description`, or if the YAML won't parse. A plugin subagent that is nameless or unparseable can still load, under its filename.